**The discernment-nudge skill**

discernment-nudge is a skill published by Anthropic that helps people check Claude's work. Discernment here means judging the accuracy and relevance of an AI's output. The skill detects when a task is complex and prompts Claude to offer nudges for further validation, so opportunities to verify the result come up before the user leaves the chat. One example from Anthropic shows it triggering after Claude completed a report on workers in the City of Philadelphia. A user can install discernment-nudge by asking Claude.